**Q: I closed my terminal after a run of the computer-use-best-practices agent from Anthropic's claude-quickstarts, and now I wish I'd saved the output. Is there any record of what happened?**

There is. The agent writes everything it sends or receives to a directory named for the run's time, `runs/<timestamp>/`. That directory holds a transcript in JSONL format (one JSON record per line) along with the screenshots as JPEG files. These recordings exist so that a run can be replayed later in the quickstart's trajectory viewer, a local app that displays recorded runs. Start it with:

```bash
python -m streamlit run dev_ui/trajectory_viewer/app.py
```

The recording happens alongside the live terminal output, so both the messages and the images from your run are on disk.